**Working with Automox policies and patches from Claude**

For policy work in Automox, Claude can draw on tools named `clone_policy`, `delete_policy`, `apply_policy_changes` and `assign_policies_to_saved_search`. Windows are the subject of `create_policy_window` and `check_window_active`. Patch approval and remediation appear in `decide_patch_approval` and `apply_remediation_actions`. All eight tools are exposed by the official Automox MCP server, the Model Context Protocol server packaged as a Claude Desktop Extension.